Hamza Alvarez runs the backend for a small ticketing app and checks availability numbers each week. He had a question about a figure he saw for Claude: was it built from the outages someone chose to report, or from what happened to real traffic?

The answer changed on December 11, 2026. Anthropic announced that it was rolling out a new way of measuring uptime on the Claude status page. Uptime is now calculated from the share of requests that succeed in each five-minute window. Previously, the number came from posted incidents, meaning the outage notices published on the page. For Hamza, the new figure reflects request outcomes counted window by window, so it does not depend on whether an incident was posted for a given stretch of time.